A developer at a logistics company pastes every table and column of a sprawling warehouse database into each prompt before asking Claude for SQL. The database keeps growing, and the approach is becoming impractical.

The Claude Cookbook's Text to SQL guide (published September 23, 2024) addresses this with Retrieval Augmented Generation (RAG). RAG retrieves only the schema entries most relevant to the user's question and sends those to Claude in place of the whole schema.

The guide's Python example uses the Anthropic SDK with `claude-sonnet-5-5` and a SQLite database. It describes each column as a short text and embeds those texts with VoyageAI's `voyage-2` model in a small custom `VectorDB` class. When a question arrives, the question is embedded too, the most similar columns are found, and they fill the schema part of the prompt from which Claude writes the SQL query.